A retrieval augmented generation (RAG) system that gives Claude a single document chunk per question lacks the material for questions whose answer is spread over two or more chunks. Loading multiple chunks at once is therefore important for the pipeline in the Claude Cookbook RAG guide dated July 2, 2024, because its 100-sample evaluation dataset includes questions that need synthesis across chunks.